**Effort parameter versus response length on Claude Opus 5**

The effort parameter controls how much Claude Opus 5 thinks rather than how much it says. Lowering effort can reduce the volume of thinking, but it does not reliably shorten the visible response. This matters because the default user-facing responses of Claude Opus 5 run longer than those of prior Opus models. To control response length, ask for it explicitly in the prompt.